**Q: Hi all! We prototyped a mid-conversation model upgrade on the Claude API, and production will run on Amazon Bedrock, maybe Microsoft Foundry later. An older write-up named only certain platforms where the reasoning carries over. Do we lose it when we move?**

That platform list is out of date. With preserved thinking, model switches work the same way on every platform. If one Claude model reads the `thinking` blocks of another, as Claude Fable 5.1 reads those of Claude Opus 5, it reads them on every platform that offers both models, and Amazon Bedrock and Microsoft Foundry are included.

Two conditions remain. The platform has to offer both the model that produced the blocks and the model reading them, and the account rules for preserved thinking still apply.